**Q: My agent's outputs can be checked against known correct answers. I'm thinking I should build the checking setup before letting the agent improve itself. Does that match Warp's advice?**

It does. For a verifiable domain, the Warp team recommends building the verification harness first and only then letting the self-improving agent tune against it. The cycle they describe has four steps: generate a reference corpus, compare the agent's output to the reference, fix, and repeat. This recommendation is conditional on the domain being verifiable. Warp gives separate guidance for domains that are not, where it points to deterministic evals wherever they exist and to feedback restricted to domain experts.